# Worked Example: A Research Agent with a Custom Skill

A developer wants a Managed Agents agent on `claude-opus-5-5` that reads web pages and formats reports with a skill the team created. The agent is defined through the Claude API's `POST /v1/agents`, a beta endpoint that requires `managed-agents-2026-04-01` in `anthropic-beta`. The relevant part of the body, with the skill ID shortened, is:

```json
{
  "model": "claude-opus-5-5",
  "skills": [
    { "type": "custom", "skill_id": "skill_01XJ5...", "version": null }
  ],
  "tools": [
    {
      "type": "agent_toolset_20260401",
      "configs": [
        {
          "name": "web_fetch",
          "max_content_tokens": 20000,
          "permission_policy": { "type": "auto" }
        }
      ]
    }
  ]
}
```

**The skill.** A user-created skill takes `type: "custom"`, and `skill_id` holds its tagged ID of 1 to 64 characters. `version` is optional and accepts a string or null.

**The size of fetched pages.** With `max_content_tokens` at 20000, a single `web_fetch` call adds at most that many tokens of fetched text to context. A PDF or other binary content is exempt from this cap.

**The origin of URLs.** The override has no `url_sources` object, the field that limits which sources contribute fetchable URLs. Leaving it out allows all of them.

**Approval of calls.** Under the `auto` permission policy, the server evaluates every fetch individually, using the tool, its input and the session content so far. Calls judged safe are allowed and calls judged high-risk are denied. If no judgement can be reached, the result is ask, although some causes produce deny. Running out of credits and reaching a spend limit at the organization level are two examples of such causes.